**Apart from domain lists, what can I tune on the Claude Managed Agents web tools, and where does each option go?**

There are two tool-specific settings besides `enabled` and `permission_policy`. `max_content_tokens` belongs on the `web_fetch` entry and caps how much fetched page content is included in the context. Its value must be a positive integer. `user_location` belongs on the `web_search` entry and localizes results, using an object with the same fields as the Messages API `user_location` parameter. In the Python SDK:

```python
agent = client.beta.agents.create(
    name="Research Agent",
    model="claude-opus-5-6",
    tools=[{
        "type": "agent_toolset_20260401",
        "configs": [
            {"name": "web_search",
             "user_location": {"type": "approximate", "country": "US"}},
            {"name": "web_fetch", "max_content_tokens": 50_000},
        ],
    }],
)
```

In the Claude Console, set both in the **Raw** view of the agent's configuration.